An uploaded file turned away for being too large leaves no trace in a Claude Enterprise organization's Activity Feed. The same is true of one refused without a verdict, and of one let through because Anthropic couldn't read whether the organization is permitted to use Inference hooks. Denied files do get records, as do files that went ahead for lack of a verdict, with no file data beyond a note that a file was involved. These rules describe Inference hooks file checks (beta).